**Got this from Claude Tag with a 403. Did we lose repo access?**

```text
repository_dispatch is not permitted for this session type.
```

No, this error says nothing about repository access. In a channel, Claude Tag acts on GitHub as the Claude GitHub App, whose GitHub Actions permissions are fixed, and sending a `repository_dispatch` event isn't among them. Any such request is refused with a `403` and the message you pasted, even when the repository is granted **Read and write**. Supplying your own token through a custom connector for `api.github.com` doesn't lift the restriction.

Don't confuse it with the similarly named `workflow_dispatch`. In a repository granted **Read and write**, Claude can dispatch a `workflow_dispatch` workflow.